The Claude Code Migration Kit, published in the GitHub repository anthropics/code-migration-kit-with-claude-code, names one case where it is mostly unnecessary: JavaScript→TypeScript. Its README describes that move as the most common migration by volume, then explains why the kit's process is largely not needed for it. TypeScript is a superset of JavaScript, so a team can adopt it incrementally, converting one file at a time, without keeping a parallel codebase alongside the original.